An equipment-sourcing agent runs on claude-opus-5-5 with a schema and a strict server tool. After the developer adds claude-opus-5-6 as a backup, the requests start failing with a 400 error.

The backup list belongs to server-side fallback, a Claude API beta (header `server-side-fallback-2026-07-01`) in which models named in `fallbacks` take over after a refusal. The API returns a 400 when these conditions meet:

- The request has a schema, from structured outputs or strict tool use.
- The requested model is Claude 5.5 or earlier.
- `fallbacks` lists a model later than Claude 5.5.
- The request includes a strict server tool other than code execution.

Code execution is the one server tool outside this rule. To avoid this particular error, the developer can remove the later model from `fallbacks`, or stop including the strict server tool that triggers it.